A furniture retailer's assembly-help chatbot builds a brand-new configuration for each customer conversation. After a prompt rewrite, complaints rise, and the engineers find they have nothing to go back to and no clean way to compare old against new.

This is the problem that Claude Managed Agents (beta) solves by keeping agents, the saved configs, separate from sessions, the runs. The reason for the split is versioning: each change to an agent becomes a new immutable version, and each session pins one when created. That allows three things:

- iterating, by tweaking the prompt or adding a tool, without breaking sessions already running;
- rolling back when a change regresses;
- A/B testing versions side by side.

All three are lost when `agents.create()` is called fresh on every run. The retailer should create one agent, update it over time, and start sessions against chosen versions.